**Q: I heard the Jump connector just feeds meeting information to Claude, same as Nevis. Nothing more to it?**

There is more to Jump's connector than meeting information. Jump, an AI platform for financial professionals, gives Claude client context made up of meetings, documents and tasks. It also supplies Jump-built skills that prepare next steps for the advisor's review. Nevis, an AI platform for wealth management, has a connector that draws on client information from meetings, documents and communications to support meeting prep and follow-up in Claude. Both connectors are part of Claude for Financial Advisors, Anthropic's suite of connectors and workflow skills for advisors.